A colleague from another department messages Lucía: "I came across your onboarding quiz while browsing. Is it finished?" It isn't. She had shared the quiz, a Claude artifact, with everyone in her organization and expected only the people holding the link to notice it.

The colleague found it on Explore. On Team and Enterprise plans, an artifact shared with everyone in the organization may also show on Explore, which is in beta. Explore is a page on the web and in the desktop app where coworkers browse shared artifacts.

To keep the quiz off that page, Lucía opens Share and turns off Show on Explore. Coworkers then need the link to find it. The quiz is still shared organization-wide, so if only a few people should see it, she should share it with just those people.